**Questions and answers: which plugin files does Claude Security's GitHub Action skill point to at its end?**

*Which skill is this?*
It is `ci-review`, part of the Claude Security plugin for Claude Code in anthropics/claude-plugins-official. Its description reads "The scan that the plugin's GitHub Action runs."

*Where are the helper scripts?*
The skill calls the helper scripts directory SCRIPTS, and gives its location as `${CLAUDE_PLUGIN_ROOT}/scripts`.

*Which file does the skill cite for the report's Coverage section?*
That is REPORT SPEC, found at `${CLAUDE_PLUGIN_ROOT}/skills/claude-security/specs/report-spec.md`. It is stored with the plugin's `claude-security` skill, not in the `ci-review` folder.

*Are SCRIPTS and REPORT SPEC the only named paths?*
No. There are four in all, the others being PATCH SPEC and PATCH REVIEW BRIEF, and each one starts from `${CLAUDE_PLUGIN_ROOT}`.

*May a path be reworded or respelled?*
The skill says the paths are substituted at invocation and tells its reader to use them verbatim.

*What is the final line of the skill?*
The file closes with an @-reference, a path written with `@` in front of it:

```markdown
@${CLAUDE_PLUGIN_ROOT}/skills/claude-security/role.md
```

*Whose `role.md` is that?*
It is the `role.md` of the plugin's `claude-security` skill. The `ci-review` skill therefore ends by referring to a file in a sibling skill's folder, the same folder whose `specs` subfolder holds `report-spec.md`.